**The tradeoff of letting Anthropic run the agent loop**

Handing the agent loop to Anthropic means your client picks up a few jobs that were automatic before. A team moving from the Claude Agent SDK to Claude Managed Agents (beta) should plan for four of them: splitting planning from execution, styling output and handling slash commands, running logic before and after tool calls, and limiting turns. In SDK terms, those are plan mode, output styles and slash commands, the `PreToolUse` and `PostToolUse` hooks, and the `max_turns` option, which TypeScript spells `maxTurns`.